A product designer working on a research assistant asks the engineering team whether users can still get replies from the Claude agent while one of its slow tool calls is in progress.

An engineer can check with the `anthropic_beta_deployment` data source in the Anthropic Terraform provider (`anthropics/anthropic`, public beta), which reads a Claude Managed Agents deployment, a configured instance of an agent. Its read-only `async_tools` attribute says whether the agent can keep working and respond to messages while its tool calls run. The setting applies to each session created from the deployment. The attribute has two nested attributes, `enabled` and `disabled`, and the engineer outputs the whole value to see the setting:

```hcl
output "async_tools" {
  value = data.anthropic_beta_deployment.research.async_tools
}
```